**Q: Naming my resource in an env var should be enough to route `ant` to Microsoft Foundry, right?**

It isn't. `ANTHROPIC_FOUNDRY_RESOURCE` on its own does not make Anthropic's `ant` CLI select Microsoft Foundry. One of three things does:

- the `ANTHROPIC_FOUNDRY_API_KEY` variable
- the `ANTHROPIC_FOUNDRY_AUTH_TOKEN` variable
- the `--foundry-resource` flag

The flag and the similarly named variable are easy to confuse, yet only the flag acts as a trigger. Foundry selection needs `ant` 2.6.0 or later. Credentials resolve on a first-match basis, so earlier sources such as `ANTHROPIC_API_KEY`, a named profile, or the Google Cloud and Claude Platform on AWS settings take precedence when present.